Dev, an Admin on Claude Enterprise, is sending a team usage analysis to an engineering director, who wants to know which colleague ran a strong example session so she can ask how it was done. Dev can't find a way to let her see names.

The control he needs in Claude smart reports is the optional "Allow attributed view for people you share with" toggle, offered when creating or sharing a report. It is available only when the org-level "Allow attribution to individual users" toggle is on. That setting is off by default, and an Owner or Primary Owner turns it on in the **Analytics** section of **Organization settings > Capabilities**.

With the org-level toggle on, drilldowns still show "User" until a viewer reveals names, and each reveal is logged. Smart reports should not be used for evaluating individual performance or making employment decisions.